Before forcing Terraform to replace a protected resource of the Anthropic Terraform provider, turn the protection off. The plan can't be relied on to warn you: it can finish without errors, the apply then fails, and resources depending on the protected one may already be destroyed by that point. The cause is that Terraform doesn't inform the provider about replacements forced with `-replace`, `replace_triggered_by`, or a tainted resource. The argument to switch off is `deletion_protection`.